Cache diagnostics availability comes down to two platforms and five model families. The feature, which explains prompt cache misses by comparing consecutive requests, is stable on the Claude API and on Claude Models on Google Cloud (Anthropic managed). Supported models:

- Fable: `claude-fable-5`, `claude-fable-5-1`, `claude-fable-5-2`
- Mythos: `claude-mythos-preview`, `claude-mythos-5`, `claude-mythos-5-1`, `claude-mythos-5-2`
- Opus: `claude-opus-4-5-20251101`, `claude-opus-4-6`, `claude-opus-4-7`, `claude-opus-4-8`, `claude-opus-5`, `claude-opus-5-5`, `claude-opus-5-6`
- Sonnet: `claude-sonnet-4-6`, `claude-sonnet-5`, `claude-sonnet-5-5`, `claude-sonnet-5-6`
- Haiku: `claude-haiku-4-5-20251001`, `claude-haiku-5-5`